Luis is writing the driver loop for a claims-report agent whose data fetching happens in a script that Claude writes. He isn't sure when to send another request and when the job is over.

The Claude Cookbook on latency optimization (November 2, 2026) showed a Python loop for programmatic tool calling, the Claude API feature where a script makes tool calls from a code execution container. It appended every assistant reply, sent results whenever the reply held `tool_use` blocks, continued on `stop_reason` `"pause_turn"`, and otherwise stopped. It also capped the run at 40 requests. Here `send` stands for Luis's own function that makes the request, and `list_paid_claims` is the tool.

```python
for _ in range(40):
    m = send(history, **extra)
    history.append({"role": "assistant", "content": m.content})
    if m.container:
        extra["container"] = m.container.id
    results = [
        {"type": "tool_result", "tool_use_id": b.id, "content": list_paid_claims(**b.input)}
        for b in m.content if b.type == "tool_use"
    ]
    if results:
        history.append({"role": "user", "content": results})
    elif m.stop_reason != "pause_turn":
        break
```